**Getting a model generation in the middle of a tool call**

A Model Context Protocol (MCP) server handling a tool call may need LLM output before it can finish. Under protocol version 2026-07-28 this takes two `tools/call` requests from the client. The first (id 1) is answered with a request for generation, containing messages plus tools. The second (id 2) is a replay that delivers the approved model response. The server's intermediate answer is an `InputRequiredResult` wrapping `sampling/createMessage`. That same version deprecated this feature, called sampling; it SHOULD NOT be adopted in new implementations, and existing ones SHOULD integrate directly with provider APIs.